A developer who wants Claude's help creating a bot for Zoom meetings, a meeting recorder, or a workflow that handles media in real time has a dedicated slash command for the job. It ships with the Zoom plugin, a partner-built Claude plugin for planning, building, and debugging Zoom integrations. The command is `/build-zoom-bot`, and its instructions are in the file `partner-built/zoom-plugin/skills/build-zoom-bot/SKILL.md` in Anthropic's GitHub repository `anthropics/knowledge-work-plugins`.